**The `Authorization` header in the Get User example**

`Authorization: Bearer $ANTHROPIC_API_KEY` is the header that authenticates the Claude API reference's example request to Get User, the beta endpoint `GET /v1/organizations/users/{user_id}` for retrieving an organization member by ID. The header's value is the word `Bearer`, a space, and then the API key, which the example takes from the shell variable `ANTHROPIC_API_KEY`. In curl it is written as follows:

```bash
-H "Authorization: Bearer $ANTHROPIC_API_KEY"
```